**Run says `completed`, so everything worked, right?**

*Our Claude Managed Agents workflow finished with `{"type": "completed"}`, yet some documents seem to be missing from the output.*

That result means only that the workflow finished running. It doesn't say whether the work passed. In the Claude Managed Agents beta, a workflow is a program the agent writes to run many agents, each in its own session thread. A run can end `completed` even though work on its threads failed or a thread couldn't be created.

To find failed work, read the events of each of the run's threads, which are those whose `session.thread_created` event had the run's `workflow_run_id`. It also helps to tell the session's agent to report what failed.